**Q: We might switch Claude Code from one cloud region to another, or add a second provider as a backup. With Claude apps gateway, do all our developers have to update their setup?**

No reconfiguration is needed on their side. Clients always talk to Claude apps gateway using the Anthropic Messages API. The gateway translates each request into what the chosen upstream provider expects, and it fails over between upstreams when you configure more than one. Because the client-facing side stays constant, operators can move to a different region, swap providers, or reorder failover without developers noticing. For example, you could add Microsoft Foundry alongside Amazon Bedrock purely through the gateway's configuration.